Parcel, a job search plugin in the Claude marketplace, supports three activities according to its listing. Users can compare job roles, tailor resumes and cover letters, and prepare for interviews. The listing says that this work draws on two things the user has: a saved career profile and job details.